On a Claude Team plan where no Owner has changed the **Publishing** setting, a member who selects **Publish to org** gets the plugin into the organization's library with no reviewer involved. If the organization scans member-published plugins, a passing security scan has to come first. This no-review behavior corresponds to the value **Open**, one of three **Publishing** values for Team and Enterprise organizations.